Effort, the parameter that steers how much a Claude model thinks under adaptive thinking, has a default on the Claude API that depends on the model. Four models default to `medium`: Claude Opus 5.5, Claude Opus 5.6, Claude Sonnet 5.6 and Claude Haiku 5.5. Claude Fable 5.2 is the exception among these five and defaults to `high`. If no default effort value is listed for a Claude model, that model does not support the parameter.